Wen maintains the backend of a logistics service. She wants its server to hand Claude Code a folder of customer-specific instructions and supporting files, and her first draft advertises only the folder's name and main document.

What she is building is an MCP skill, a skill served to Claude Code by a Model Context Protocol (MCP) server. Her draft misses a requirement: the server should list every file in the skill, each with its SHA-256 digest. If the skill contains six files, all six get listed and each carries its own digest. The MCP Skills extension, at `https://modelcontextprotocol.io/extensions/skills/overview`, describes how to do this.

Before shipping, Wen should also check which skill features are unsupported in MCP skills, which users can use MCP skills, and why a server's skills might not load. Each server shows up to 100 skills in Claude Code.